A manufacturer is introducing Claude to several hundred plant and office staff. The CIO wants everyone working from one tested set of procedures and does not want homemade variants circulating.

The "Admin curated" governance posture delivers that. Admins provision skills (task instructions for Claude) and plugins (bundles of skills and connectors), and users only consume them. Users cannot create personal skills, and sharing is disabled both between peers and from a user to the whole organization.

The administrator enters these values in Organization settings, where the policy settings are under Plugins & skills (Policy tab):

| Setting | Value |
|---|---|
| Skills | On |
| User-created skills | Off |
| Skill sharing | Off |
| Publishing | Off |

Skills stays On even in this tightest posture, while the three settings for creating, sharing and publishing are Off. The posture does not currently govern connector access.